A C# developer on a hotel housekeeping planner is writing test fixtures for agent notifications and needs a realistic sample. She also has to decide which time value fills her "happened at" column.

One sample is enough for the structure, because all Claude Managed Agents webhook events (beta, Claude API and Claude Platform on AWS) share an envelope:

```json
{
  "type": "event",
  "id": "whe_9d5c1f7e...",
  "created_at": "2026-03-18T14:05:22Z",
  "data": {
    "type": "session.status_idled",
    "id": "sesn_01XYZ...",
    "organization_id": "8a3d2f1e-...",
    "workspace_id": "c7b0e4d9-..."
  }
}
```

The outer `id` identifies the event. Inside `data`, `type` says what happened and `id` names the resource to fetch.

Her column should hold `created_at`, the moment the event occurred. It's spelled `CreatedAt` in C# and Go, and `createdAt` in Java and PHP. The `webhook-timestamp` header is the wrong choice, since it times the delivery attempt and is regenerated on each retry.